# How the MCP Registry verifies a domain over HTTP

The official MCP Registry, currently in preview, requires authentication before anyone publishes a server. HTTP authentication is one of its domain-based methods. The publisher hosts a file at `/.well-known/mcp-registry-auth` on the domain and then runs `mcp-publisher login http`, using the `mcp-publisher` CLI tool.

The fetch that decides the outcome is made by the Registry, from its own infrastructure. A `curl` command that works on the publisher's laptop therefore does not prove that login will succeed, because the Registry itself has to reach the endpoint.

That fetch is an ordinary HTTPS request: `GET https://<domain>/.well-known/mcp-registry-auth`, carrying the headers `Accept: text/plain` and `User-Agent: mcp-registry/1.0`. The entire request has 10 seconds to finish.

The endpoint must reply `200 OK`. The Registry follows no redirects, so a `301`, a `302` or any other `3xx` status fails verification.

The body must be the proof record, the line of the form `v=MCPv1; k=...; p=...` that the login command prints, where `k=` names the algorithm and `p=` holds the public key. It can be at most 4096 bytes long. A `200 OK` whose body is an HTML error page does not pass. Whitespace around the record and trailing newlines are trimmed, so they alone never produce a signature mismatch, but the public-key data should not be edited or wrapped.

The hosted Registry runs on Google Cloud. Its request comes from Google Cloud addresses, and there is no fixed address to allowlist per request. A geo-block or IP allowlist that leaves out Google Cloud address ranges causes verification to fail.